**`claude plugin marketplace add`**

`claude plugin marketplace add` registers a plugin marketplace with Claude Code. Given a local directory that contains `.claude-plugin/marketplace.json`, it makes that directory a marketplace you can install plugins from:

```bash
claude plugin marketplace add ./my-marketplace
```

In a terminal, the command prints `✔ Added marketplace: my-marketplace (declared in user settings)`. The words in parentheses mean that the marketplace has been recorded in your user settings file. Installing a plugin from it is a separate step.